**On-call runbook: backlog in a self-hosted Claude Managed Agents environment**

Use this runbook when work seems to be piling up in an environment of type `self_hosted`. Claude Managed Agents is in beta, so raw requests need `anthropic-beta: managed-agents-2026-04-01` plus an `anthropic-version` header. SDK names below apply to Python and TypeScript.

**Step 1: identify the environment.** `GET /v1/environments` lists environments, and `GET /v1/environments/{environment_id}` returns the details of one.

**Step 2: read the queue.** Call `GET /v1/environments/{environment_id}/work/stats` (WorkQueueStats, `client.beta.environments.work.stats`). It reports on the self-hosted work queue: depth, pending items and workers. Authentication for this endpoint is `x-api-key`.

**Step 3: stop a claimed item if it must not go on.** StopWork targets one claimed work item by its ID and likewise authenticates with `x-api-key`:

```
POST /v1/environments/{environment_id}/work/{work_id}/stop
x-api-key: <key>
anthropic-version: 2026-10-21
anthropic-beta: managed-agents-2026-04-01
```

The SDK equivalent is `client.beta.environments.work.stop`.

**Step 4: change or replace the environment.** An update is a `POST` to `/v1/environments/{environment_id}`, the same path used for retrieval. A replacement is created with `POST /v1/environments`.

**Do not archive as a temporary pause.** `POST /v1/environments/{environment_id}/archive` looks like a quick way to block new sessions, and it does block them, since new sessions cannot reference an archived environment. It also leaves the environment read-only for good, because archived is the terminal state and there is no unarchive. Existing sessions keep going after the archive call, so it does not halt them either.